Expecting a long result, a developer at a car rental company on Claude Enterprise sketches a `while` loop that fetches spending one batch at a time for hundreds of branch projects in claude.ai. The loop is unnecessary in Python.

The Python SDK exposes the beta Usage and Cost Analytics API cost report as `client.beta.organization.analytics.cost.list(...)`. It accepts `starting_at`, `ending_at`, `group_by` and `limit`, and it requests every page on its own, so an ordinary `for` loop visits all rows:

```python
client = anthropic.Anthropic()

rows = client.beta.organization.analytics.cost.list(
    starting_at="2026-11-01T00:00:00Z",
    ending_at="2026-12-01T00:00:00Z",
    group_by=["claude_project_id", "tags.claude_project[cost_code]"],
    limit=1000,
)

for row in rows:
    print(row.group.claude_project_id, row.cost.amount)
```

Here `cost_code` is the key of a project tag, a label that the organization puts on its projects. The printed amounts are decimal strings in cents.